Top-level `"cache_control"` is a prompt caching option in the Claude Messages API. Set directly on the request body, at the same level as `model`, `max_tokens` and `messages`, it automatically places the cache marker on the last cacheable block. It is an alternative to the manual approach, in which a developer picks a specific block, such as a system text block, and writes `cache_control` inside it.